**Changing a few Claude Code settings for one group**

When a group should keep nearly everything it has today and differ in only a few Claude Code settings, begin its configuration from a copy of the organization-wide one, make the edits, and save. This applies to server-managed settings on an Enterprise plan without HIPAA enabled, and the group must already exist. To get there, open **Organization settings > Claude Code > Managed settings** on claude.ai and click **Add configuration**, which is followed by picking the group and the starting point.